**Q: I can point `commands` at a folder in my Claude Code plugin manifest, so I figured `agents` takes a folder as well. Does it?**

It doesn't. In `.claude-plugin/plugin.json`, `agents` accepts only agent `.md` files, as one path or an array, and directories aren't allowed. `commands` is more flexible: flat `.md` command files, directories of them, or an object mapping each command name to a `source` file or inline `content`.

Both keys replace their default scan (`agents/` and `commands/`), so list everything you still want loaded.

```json
{
  "name": "deploy-tools",
  "agents": ["./agents/reviewer.md"],
  "commands": {
    "status": {
      "source": "./commands/status.md",
      "description": "Show the current deployment status"
    },
    "about": {
      "content": "Explain what the deploy-tools plugin provides.",
      "description": "Describe this plugin"
    }
  }
}
```